To start a Claude Managed Agents session with an uploaded file already in place, PHP code supplies two values at creation time: the file's ID, which is `$file->id` from `$client->files->upload()`, and a mount path such as `/data.csv`. They go into the `resources` list beside the stored agent ID and the environment ID. The class pairing them is `Anthropic\Beta\Sessions\BetaManagedAgentsFileResourceParams`, written here for Claude PHP SDK 1.0.0+.

```php
use Anthropic\Beta\Sessions\BetaManagedAgentsFileResourceParams;

$csv = BetaManagedAgentsFileResourceParams::with(
    fileID: $file->id,
    mountPath: '/data.csv',
);

$session = $client->beta->sessions->create(
    agent: $agent->id,
    environmentID: $environment->id,
    asyncTools: ['type' => 'enabled'],
    resources: [$csv],
);
```